**When is streamed JSON ready to parse?**

Collecting the streamed pieces of a schema-following answer from Claude isn't enough to begin parsing. The response might have been cut short when it hit the token limit, or it might have ended in a refusal. A client using structured outputs on the Claude API should first find out why generation stopped and only then pass the data on. While streaming, that information is the stop reason carried by the `message_delta` event.